**Q: Does Anthropic publish anything that helps Claude build and test skills, or do I have to work it all out by hand?**

There is a skill for exactly that. The skill-creator plugin in the GitHub repository anthropics/claude-plugins-official contains a skill named `skill-creator`, defined at `plugins/skill-creator/skills/skill-creator/SKILL.md`. A skill is a set of instructions in a SKILL.md file, and this one has three jobs: creating new skills, modifying and improving existing ones, and measuring skill performance.

Its description says to use it when a user wants to create a skill from scratch, edit or optimize an existing skill, run evals to test a skill, benchmark skill performance with variance analysis, or optimize a skill's description for better triggering accuracy.